**Mid-conversation system messages for harness notices on Claude Sonnet 5.5**

A mid-conversation system message is where notices from the harness, the code running the agent loop, should go in a Claude Sonnet 5.5 session. Reminders are one example. If the user has also typed something mid-turn, the system message comes after the user's words and remains separate from them. A single block must never hold both a notice and user text. The separation helps prevent the model from misreading the user's real message as prompt injection, meaning malicious instructions arriving through tool results.